An instructor preparing a C++ workshop on Zoom integration for Windows wants students to work out for themselves which callbacks a listener class needs, instead of copying a finished list.

A four-step method appears in the Windows build-errors guide of the partner-built Zoom plugin for Claude, in anthropics/knowledge-work-plugins. Open the SDK header file, for example `meeting_service_interface.h`. Search for the interface class, for example `class IMeetingServiceEvent`. Look for all methods marked with `= 0`, which means pure virtual. Then implement every single one. The guide shows what such methods look like in a Zoom Windows SDK header:

```cpp
class IMeetingServiceEvent {
public:
    virtual void onMeetingStatusChanged(...) = 0;  // Must implement!
    virtual void onMeetingStatisticsWarningNotification(...) = 0;  // Must implement!
    // ... etc
};
```

Completeness matters because the guide traces error C2259, "cannot instantiate abstract class", to missing implementations of these pure virtual methods.